A `git` or `gh` request can act as a GitHub App even though the sandbox that issued it doesn't hold the app's token. The default arrangement sends such requests through Anthropic's service, which attaches the token along the way. This is how sessions of PR Steward, the agent for a team's open GitHub pull requests, use the token when they run in an Anthropic-hosted environment.